Enterprise Data Controls stops short of one kind of Claude traffic: requests that a company sends through a software vendor's product are not covered. When the company uses Enterprise Frontier Safeguards (EFS, in beta) through a vendor, it holds its own bucket and key, and the vendor helps to set them up. Reviewing each Safety Case is also the job of the company's team.